Due-diligence questionnaires need answers, investor letters need drafting, meetings need preparation and materials need producing. At an investment firm these jobs fall to investor relations and fundraising teams, which work with Claude on all four, according to Anthropic. The company sets this out under the heading "Back office: Investor relations" in its guide titled "The AI investment firm."